**Trimming old messages between requests on a Claude Mythos model**

An application that rewrites earlier messages as a conversation grows, and keeps resending thinking blocks, will see 400 errors from Claude Mythos 5.2. Edits to `system` or `tools` have the same effect. The mechanism behind these errors is the prefix check, which catches changes to earlier parts of a conversation. For Amazon Bedrock users coming from Claude Mythos 5.1, the error is a breaking change. Such code should be put through the prefix check test against `claude-mythos-5-2`.